**Does the conversation have to stop while the summary is written?**

*Our live agent on the Claude API can't sit idle during summarization. I was hoping to make threshold compaction run asynchronously.*

Compaction at a token threshold can't run in the background. It runs inside the very request whose input tokens reach the threshold.

Use compaction on demand, which is in beta like the threshold kind and uses the header `compact-2026-09-04` with the top-level `compaction` parameter. It can run in the background: the summary request runs while your agent's work continues, and you swap the returned compaction block into the history when it arrives.

Background compaction can also be combined with keeping recent turns word for word, in which case the summary covers only the older turns.